Halfway through an afternoon session in Claude Code, Dmitri opens his project's instruction file in a separate editor, adds a rule about error handling and saves it. His next request comes back as if the rule did not exist, and he suspects a typo.

The cause is timing. Claude Code reads `CLAUDE.md`, the markdown file with a project's instructions, at session start and does not re-read it from disk on each turn. An edit made mid-session is picked up the next time Dmitri does one of two things: runs `/compact`, or opens the file through `/memory`.

```
/memory
```

After either command, the new error-handling rule is part of what Claude works from. If Dmitri runs neither, the edit is not lost. It takes effect in his next Claude Code session.